# Reference card: the authorization code request to `auth.claude.com`

**Feature:** Linked billing, Claude Platform OAuth (beta, subject to change).
**Purpose:** turn the code from an approved callback into a connection ID and the customer's OAuth tokens.
**Request:** `POST https://auth.claude.com/v1/oauth/token` with a JSON body. No SDK covers this host, so it is called over plain HTTP.
**Deadline:** the code lasts 5 minutes.

| JSON field | Value |
| --- | --- |
| `grant_type` | `"authorization_code"` |
| `code` | The code from the callback |
| `code_verifier` | The PKCE verifier, the random secret your back end created when this approval began |
| `redirect_uri` | The one sent in the pushed authorization request, unchanged |
| `client_id` | Your app's client ID |
| `client_assertion_type` | `"urn:ietf:params:oauth:client-assertion-type:jwt-bearer"` |
| `client_assertion` | Your client assertion |

In Python, the assertion can be read from the file that `CLIENT_ASSERTION_FILE` names, and the request sent with `httpx2`, which comes with the Anthropic SDK. Here `body` holds the other six fields:

```python
import os
from pathlib import Path

import httpx2

assertion_file = Path(os.environ["CLIENT_ASSERTION_FILE"])
body["client_assertion"] = assertion_file.read_text().strip()

response = httpx2.post(
    "https://auth.claude.com/v1/oauth/token", json=body, timeout=10
)
```

**Outcomes other than success**

- `invalid_grant` points at three of the fields above: the redirect URI was wrong, the verifier was wrong, or the code had expired or been used already. An incorrect `redirect_uri` or `code_verifier` spends the code, and only a fresh approval from the customer produces another.
- `unauthorized_client` usually points at the app's setup: there is no operator service account, there is no default workspace, or the workspace is archived.
- A timeout is handled by submitting the identical code one more time.